A sports league's operations developer has a ticket to show Claude spending per club. Someone has commented that the work is blocked until every claude.ai project is labeled, since most staff simply open chats and Cowork sessions.

That blocker isn't real. For a Usage and Cost Analytics API report with chat and session tags, which counts labeled work outside projects, tagged projects are optional. The league does need two things first:

1. The prerequisites for a report by project tag: access, a tag key, and an Analytics API key.
2. A tag that members can add to chats and sessions. An owner enables this on the claude.ai tags page by setting the tag's **Chats and sessions** setting to **Optional** or **Required**.

These reports are in beta and limited to eligible Claude Enterprise organizations, so the league's access is part of the checklist.